Entity-level controls, as described by the `audit-support` skill in Anthropic's finance plugin, are broad controls that operate at the organizational level and affect multiple processes. Two of its examples concern financial reporting itself. One is financial reporting competence, which covers staffing, training and qualifications. The other is the period-end financial reporting process, which covers close procedures and GAAP compliance reviews. The plugin is part of the `anthropics/knowledge-work-plugins` GitHub repository, and the skill supports SOX 404 compliance.